**Decision guide: Claude Code says artifacts need a claude.ai login**

Claude Code refuses to publish or read an artifact when the session has no claude.ai login that it can use for artifacts. The message comes in several forms, and its wording tells you which step applies. One form is:

```text
Artifacts need a claude.ai login. Run /login and select "Claude account with subscription", then retry — the "Anthropic Console account" option does not provide claude.ai credentials.
```

| What the message says | What to do |
| :- | :- |
| It asks you to run `/login`, as above | Run `/login` and choose **Claude account with subscription**. Choosing "Anthropic Console account" supplies no claude.ai credentials. |
| It names a credential that takes precedence, such as `ANTHROPIC_API_KEY`, an `apiKeyHelper` setting, or a Console key saved by a previous `/login` | Remove that credential as the message instructs, then run `/login`. |
| This remote session authenticates through the machine that launched it | Sign in to claude.ai on the launching machine, then reconnect the session. |
| The session's host environment injects the credential | The credential can't be changed in this session. Start a session that is signed in to claude.ai. |

The last two rows differ in where the fix happens. In the remote case, you keep the session and correct the login on another machine before reconnecting. In the injected case, you move to a different session.

A claude.ai login is only one of the requirements. Artifacts also depend on other availability conditions, such as your plan, your model provider, and your organization's policy.